# Design note: choosing the `Resource` value in Claude Platform on AWS policies

IAM policies for Claude Platform on AWS use either a workspace ARN or `"*"` as the resource. Two policies with different jobs show when each value fits.

**Provisioning uses the wildcard.** A deployment pipeline that sets up workspaces needs to manage them but has no reason to call a model. Its policy allows five workspace actions and no inference actions:

```json
{
  "Version": "2012-10-17",
  "Statement": [
    {
      "Effect": "Allow",
      "Action": [
        "aws-external-anthropic:CreateWorkspace",
        "aws-external-anthropic:GetWorkspace",
        "aws-external-anthropic:ListWorkspaces",
        "aws-external-anthropic:UpdateWorkspace",
        "aws-external-anthropic:ArchiveWorkspace"
      ],
      "Resource": "*"
    }
  ]
}
```

The wildcard is needed because `CreateWorkspace` and `ListWorkspaces` act at account level, where naming a workspace ARN has no effect. The short action list is what keeps this role narrow.

**Feature lockdown uses the workspace ARN.** Suppose one of the provisioned workspaces handles Zero Data Retention (ZDR) data that must not persist server-side. A `Deny` on `aws-external-anthropic:CreateBatchInference` and `aws-external-anthropic:CreateFile` suits that case, and its `Resource` is the ARN of that workspace, in the form `arn:aws:aws-external-anthropic:{region}:{account-id}:workspace/{workspace-id}`. Batch processing and file upload are blocked there, and synchronous inference stays usable for a principal whose other policies allow it.

**Manual changes remain possible.** The Admin API is one of three ways to create, update or archive a workspace. The AWS Console offers the same operations, and so does the Claude Console for someone who has the Admin role.